Before each release, Ilse, a front-end designer on a Linux laptop, has Claude Code run a script that opens her pages in Chromium and takes screenshots. Today the browser quits at launch and prints:

```
No usable sandbox!
```

Ilse recently enabled Bash sandboxing, which puts Claude's shell commands in a sandbox with limits on file writes and reachable hosts. Chromium creates user namespaces, and on Linux and WSL2 programs that do so can fail inside a sandboxed command.

For this particular error, the remedy is a flag on the browser. She has the script start Chromium with:

```
--no-sandbox
```

The flag has a cost that she should know about before using it: it turns off the sandbox that Chromium itself uses for web content.